**I'm new to all this. When the claude-tag-troubleshoot docs say "@Claude", what exactly are they talking about, and what's running behind it?**

The README for claude-tag-troubleshoot, a plugin in Anthropic's anthropics/claude-tag-plugins repository, defines @Claude as the agent that responds when you tag `@Claude` in a chat surface that has been connected. Behind that agent are remote Claude Code sessions. The plugin's diagnostic works at that level: it runs from inside a session to find out why a plugin or skill configured in admin settings did not load.